The `token_lifetime_seconds` value on a federation rule is one of two caps on an Anthropic access token minted by Workload Identity Federation for the Claude API. It defaults to 3,600 seconds. The other cap is double the time left on the JWT from the identity provider (IdP), and the smaller cap applies, with a floor of 60 seconds. A JWT with 600 seconds remaining, exchanged under a default rule, therefore yields a 1,200-second token. The JWT-based cap stops the token from outlasting its upstream identity by more than a small margin.